**What is `ReviewExpiryDays`, and why can't I edit the lifecycle rules by hand instead?**

*I normally manage S3 lifecycle configuration directly.*

`ReviewExpiryDays` is the one supported way to change the lifecycle rules on an Amazon S3 bucket used for Enterprise Frontier Safeguards (EFS, in beta) customer-owned storage. Make changes only by setting it.

Two kinds of change break the bucket's checks. Turning on S3 Object Lock is one, and adding a lifecycle rule that expires or archives objects is the other. After either, the bucket fails **Test setup** and also fails Anthropic's daily check, which runs once a day on each bucket that a workspace uses or that shows as **Draining**.